# Design note: adding Google Cloud support to a telemetry admin script

**Goal.** Our shell script edits telemetry destinations, the OTLP/HTTP endpoints that receive an organization's OpenTelemetry spans from the Claude API. It calls the beta operation `POST /v1/organizations/telemetry_destinations/{destination_id}` and already handles the direct API and Claude Platform on AWS. Google Cloud (Anthropic managed) is the third platform that offers this operation, and this note adds it.

**Decision 1: branch per platform.** Base URL and authentication method vary by platform, so the script selects both from a platform setting and builds the JSON body once.

**Decision 2: obtain a Google token at call time.** The Google Cloud branch keeps the `Authorization: Bearer` header shape of the direct call but changes what goes in it. In place of an Anthropic API key, it inserts an access token from Application Default Credentials, produced by `gcloud auth application-default print-access-token`.

**Decision 3: keep the workspace header in the AWS branch.** `anthropic-workspace-id: $ANTHROPIC_AWS_WORKSPACE_ID` identifies the workspace in the Claude Platform on AWS example. The Google Cloud and direct examples go without it, so the new branch leaves it out.

**Decision 4: refuse empty updates.** The curl template for the Google Cloud branch is:

```bash
curl https://claude.googleapis.com/v1/projects/$ANTHROPIC_GOOGLE_CLOUD_PROJECT/locations/global/claudeOrganization/invoke/v1/organizations/telemetry_destinations/$DESTINATION_ID \
    -H 'Content-Type: application/json' \
    -H 'anthropic-version: 2026-10-21' \
    -H "Authorization: Bearer $(gcloud auth application-default print-access-token)" \
    -d '{}'
```

Its `{}` marks where the real fields go. Because the operation requires one field or more, such as `display_name`, `endpoint_url` or `state`, the script stops before sending when the operator has supplied none.